Gambit Robotics evaluated several AI models before choosing Claude for its core product, a real-time cooking guidance device. Anthropic's case study names three deciding factors: reasoning, context and tone. Cooking involves partial camera views, occlusions, heat changes and users who talk mid-action, so Gambit needed a model that could reason through that ambiguity without hallucinating or over-correcting. The model also had to hold an entire cooking session in memory.